**Q: Someone left our company last week and I removed them from our Claude Team plan. Where's my refund for their seat?**

Removing a member from a Claude Team plan does not generate an immediate credit or refund. What you get back is the seat itself: it becomes open, and you can assign it to another member of your team. This works the same way on both billing intervals. On a monthly plan, a seat freed in the middle of a billing cycle is available for reassignment, and on an annual plan, so is a seat freed at any point during the subscription year. If you're hiring a replacement, that open seat is the one to give them.